**Questions and Answers: Processes and Compliance in the Operations Plugin**

*What is the Operations plugin for?*
According to its listing in the Claude plugin marketplace on claude.com, Operations helps optimize business operations. The listing's scope runs from vendor management and process documentation through change management and capacity planning to compliance tracking.

*Two skills have "process" in their names. How do they differ?*
One records and the other improves. The process-doc skill documents a business process, while process-optimization analyzes business processes and makes them better.

*What forms does process-doc work in?*
The listing names flowcharts, RACI, and SOPs. A RACI (responsible, accountable, consulted, informed) clarifies who owns what, and an SOP is a standard operating procedure.

*When is process-doc the right choice?*
It is intended for a process that lives in someone's head and needs formalizing, for building a RACI when ownership needs clarifying, and for writing an SOP for a handoff or an audit.

*Which words trigger process-optimization?*
A user can say "bottleneck", "too many steps", "streamline this workflow", "how can we improve", or "this process is slow". Each appears among the skill's listed trigger phrases.

*Audits come up under more than one skill. Which does what?*
Writing an SOP for an audit is a use of process-doc. Keeping track of compliance requirements and audit readiness belongs to compliance-tracking.

*How is compliance-tracking triggered?*
Its listed phrases include the general terms "compliance", "audit prep", and "regulatory requirement", along with the names "GDPR", "ISO 27001", and "SOC 2".